**Self-check: keep, change or delete in the `anthropic` Python SDK 1.x**

Each item is 0.x code about to run on 1.x. `Order` is a Pydantic model. Decide what to do before reading the answer.

**A.** `client.messages.parse(..., output_format=Order)`

Keep it. A type is the one `output_format` value the `parse()`, `stream()` and `tool_runner()` helpers still take. Only dict values need migrating to `output_config`.

**B.** `client.messages.count_tokens(..., output_format=Order)`

Keep this as well. The non-beta token counter continues to accept a class.

**C.** `client.beta.messages.count_tokens(..., output_format={"type": "json_schema", "schema": Order.model_json_schema()})`

Change it to `output_config={"format": {...}}`. Substituting `output_format=Order` is not an option: the beta counter only ever accepted the dict form, and in 1.x it has no `output_format` parameter.

**D.** `client.messages.create(..., model="claude-sonnet-4-6", temperature=0.2)`, in a module with a documented determinism requirement that sends API version `2023-06-01`.

Change it. All three conditions for keeping a sampling setting hold: the API version is `2023-06-01`, Claude Sonnet 4.6 accepts the parameter, and the dependence is visible. The setting goes through `extra_body`, which the SDK merges as-is into the request JSON:

```python
client.messages.create(..., model="claude-sonnet-4-6", extra_body={"temperature": 0.2})
```

**E.** The same call, with nothing in the code showing that the value matters.

Delete the argument. Without visible dependence, `extra_body` is not appropriate.

**F.** A unit test whose only purpose is to confirm that `top_k` reaches the request.

Change it instead of removing it. Point the assertion at a surviving parameter such as `service_tier`, `metadata`, `max_tokens` or `stop_sequences`, so the test still verifies forwarding.